`ant beta:sessions:events list` is the `ant` CLI command that lists the events of a Claude Managed Agents session. Once the agent has replied, these flags make it print the conversation as plain text:

```bash
ant beta:sessions:events list \
  --session-id session_01JZCh78XvmxJjiXVy3oSi7K \
  --type user.message \
  --type agent.message \
  --transform 'content.0.text' \
  --raw-output \
  --format auto
```

`--type` is repeated, once for each event type to include. `--transform 'content.0.text'` selects the text of the first block in every message, and `--raw-output` drops the quotes around it. `--format auto` overrides the interactive explorer that list commands open by default in a terminal.